**Can Claude actually help me prepare for consulting case interviews, or is it only good for writing?**

It can do much more than write. Claude is able to pull data out of case materials, build financial models from that data, and analyze the work you produce, which together let you practice consulting cases and get feedback on them.

The useful part is the division of labor. Claude takes on the repetitive jobs, meaning data entry and organizing the spreadsheet, and you spend your time on the strategic thinking. After you have worked through the analysis yourself, Claude can review what you did.